**Q: I keep seeing "Eve" come up in legal tech conversations. What is it, and does it have many customers?**

Eve Legal, usually called Eve, is an AI-native platform for plaintiff-side law firms. It is a North American startup in the legal industry, and it builds on Anthropic's Claude Platform. According to Anthropic's customer case study on Eve Legal, over 1,700 firms were running on the platform roughly two years after its launch. Of those firms, 500 were added in the quarter of the case study alone. Both figures describe Eve's customer base at the time that case study was written.